A hospital network reorganizes its departments every few months, and its systems administrator, Tomás, wants a script that creates, changes and removes the matching groups in Zoom's chat directory. He needs to know which permissions the script's app should have.

Zoom calls these IM directory groups. The granular OAuth scopes reference in the Zoom plugin for Claude, part of Anthropic's knowledge-work-plugins repository, gives one scope (an OAuth permission string) per action:

| Action | Scope |
|---|---|
| Create a group | `contact_group:write:group` |
| Retrieve a group | `contact_group:read:group` |
| Update a group | `contact_group:update:group` |
| Delete a group | `contact_group:delete:group` |
| List groups | `contact_group:read:list_groups` |

None of these is listed in bare form. Each takes an `:admin` or a `:master` suffix, so Tomás writes the full string, such as `contact_group:write:group:admin` for creating a group or `contact_group:delete:group:master` for deleting one.